**Pre-deploy checklist for an agent with live Claude conversations**

Run through this list before releasing an application that uses the Claude API with a preserved-thinking model such as `claude-fable-5-1` or `claude-sonnet-5-5`. These models check thinking blocks against the content that preceded them, and a failed check can return a 400 error.

- [ ] **Does the release touch the system prompt or tools?** If so, it alters conversations in progress. Even the fix that makes your code append-only can count.
- [ ] **Is each running conversation pinned?** It should keep receiving the `system` and `tools` from its last successful request, because its newest thinking was produced after that version. An earlier version would invalidate that thinking. Only new conversations get the update.
- [ ] **Is any change made for safety?** A removed tool or changed instruction of that kind also goes to running conversations. Append a system message with the instruction, or one with a `tool_removal` block plus the beta header for your case.
- [ ] **Did serialization change?** Confirm that unknown block types survive and that no blocks are reordered, merged or split, since that changes what precedes all later blocks.
- [ ] **Is the stream parser custom?** It may lose a thinking block that got no text, which the SDK's stream helpers retain.
- [ ] **Do forks only append?** A branch's instruction goes in its first new user message or a system message following it. A conversation with a different history can't inherit thinking and begins from a summary.
- [ ] **Can the app delete a secret or personal data?** Such deletion takes priority over valid thinking. It must reach every message and summary repeating the text, plus the `thinking` and `redacted_thinking` blocks after its first appearance. A compaction block (an API-written summary) holding it is deleted and replaced by your own summary.